Revenue and Net Revenue are different definitions, as are EBITDA and Adjusted EBITDA, so a financial summary slide in a pitch deck has to use whichever definition its underlying documents use. Growth rates need a consistent calculation method, and they should agree with the figure in those documents or with a calculation done by hand. Both requirements appear in the content mapping reference of the pitch-deck skill, which belongs to the Pitch Agent plugin in Anthropic's anthropics/financial-services repository.